Easy and hard cases score differently no matter which variant runs them, and that between-case variance feeds into each variant's own confidence interval in a hillclimb eval report (claude-api skill, state schema v2). Two `SplitScore` intervals may overlap for this reason while a real difference exists. Taking the variant-minus-reference difference within each shared case cancels the between-case variance, which can reveal a delta that is clearly away from zero. This more powerful paired comparison is the one recorded in a `PairedDelta`.